Support tickets for a tutoring marketplace all say the same thing: "Recording failed." Dana, the support engineer, cannot tell whether the tutor lacked permission or a recording was already running, and she wants the app to show different messages.

The error-handling example in the Zoom plugin (anthropics/knowledge-work-plugins) for the Zoom Video SDK for Web separates the cases by `error.type`. When `recordingClient.startCloudRecording()` fails, `'INVALID_OPERATION'` means recording is not available or is already in progress. `'INSUFFICIENT_PRIVILEGES'` means the user doesn't have permission to record.

```javascript
try {
  await recordingClient.startCloudRecording();
} catch (error) {
  if (error.type === 'INVALID_OPERATION') {
    // Recording not available or already recording
  } else if (error.type === 'INSUFFICIENT_PRIVILEGES') {
    // User doesn't have permission to record
  }
}
```

Dana asks the developers to put a distinct message in each branch. The first message has to cover two possibilities, since `'INVALID_OPERATION'` is used for both.